**Were Vanta's engineers keen on AI coding tools from the start?**

No. Iccha Sethi, Vanta's VP of Engineering, said, "Our team had previously tried alternatives and remained skeptical of code generation tools." That changed when the team used Claude 3.7 Sonnet with Cursor, after which Vanta reported dramatic improvements in developer productivity. Sethi credited the model's output: "The high-quality code produced by Claude 3.7 Sonnet has built genuine trust among our engineers in AI coding tools, showing these solutions are truly effective." This internal use by Vanta's developers came in addition to its core, customer-facing use of Claude, which is generating remediation instructions for failed compliance tests.